At a logistics company, the infrastructure group created a shared Claude Managed Agents environment in the Console. A developer building a route-report deployment keeps her own agent in the repository, but she has no file for that environment to point at.

Files synced by `ant apply` (Anthropic CLI, `ant` 2.18.0 or later) normally reference one another by relative path. For a resource these files don't manage, she writes its ID instead, such as `agent_01...` for an agent or `env_01...` for an environment. The reference lines in her deployment's frontmatter mix both styles:

```yaml
agent: ../agents/route-report.md
environment_id: env_01...
```

Here `env_01...` stands for the shared environment's full ID. The agent path is resolved and its ID filled in by `ant apply`. Anything else written in such a reference is sent to the API as written.